**Reaching local files and firewalled systems from Claude Desktop**

Files on a user's disk, tools installed on that computer, and systems that sit behind the user's firewall are all reachable by an MCP server that runs on the same machine. Such a server uses stdio as its transport and needs no cloud infrastructure. In Claude Desktop, the single-click package for a server of this kind is the MCP Bundle, a zip archive with the `.mcpb` extension.